**`confirmed` in `patches.json`**

`confirmed` is a field in `patches.json`, the fix record of the Claude Security plugin for Claude Code. `confirmed: false` means the verifier, the agent that checks the work, named what in the pre-change code defeats the finding's exploit, so the unit was declined as not confirmed. A value of `true` is accepted and carried to the output file `patches.jsonl`, but it renders nothing. If a still-reachable attack path into other code is reported beside `confirmed` false, that path is recorded with the kind `set_aside`.